Each message in Claude Code is sent as a new API request. The model keeps no memory from one request to the next, so every request has to be read with its full context. That context consists of the system prompt, the project context, all earlier messages and tool results, and the message that was just written.